# Decision Guide: Choices in a Client Performance Report

The `client-report` skill in Anthropic's anthropics/financial-services repository sets rules for the judgment calls that arise when a portfolio performance report is prepared for a client.

**Should returns be net or gross of fees?** Net of fees is the required basis. The exception applies when the client or compliance requires gross performance.

**Which benchmark should the portfolio be measured against?** Take the one in the investment policy statement (IPS). The skill says that benchmark selection matters and rules out picking "whatever looks best".

**Should each client get a different layout?** No. Reports should be consistent across clients, and a standard template is the stated way to achieve that.

**How much detail should appear?** This does vary by client. Some clients want every holding, and others want a one-page summary, so the level of detail is matched to the person receiving the report.

**How technical should the market commentary be?** For a retail client, it should contain no jargon. For a sophisticated investor, it can be more technical. In both cases the commentary stays brief: 2-3 sentences on the quarter's markets, an account of the effect on the portfolio, and 2-3 sentences on outlook and positioning rationale.

**Can disclaimers be dropped?** They cannot. Appropriate disclaimers and disclosures, such as those on past performance and risk factors, are always included.

**Is a new template ready to send?** A new template is reviewed for compliance approval before its first distribution.